On May 7, 2026, Boris Cherny of Anthropic was scheduled to speak in San Francisco, USA, starting at 09:30AM and ending at 09:45AM. The occasion was Anthropic's developer conference, Code w/ Claude 2026 San Francisco. That quarter-hour morning slot, with Cherny named as its speaker, carried the title "Community general session."